Priyanka runs the integration layer for an internal chat tool. Reading the logs, she sees the app asking the same server for its versions and feature list again and again, and she is about to invent her own rule for remembering the answer.

She should look at what the protocol offers first. In the Model Context Protocol (MCP) specification version 2026-07-28, the request her app keeps repeating is `server/discover`, which returns a server's protocol versions, capabilities, and identity. This operation supports caching. The specification's example result includes two fields alongside the discovery data:

```json
{
  "ttlMs": 3600000,
  "cacheScope": "public"
}
```

Those values, `3600000` and `"public"`, belong to one example response. Priyanka has her client read `ttlMs` and `cacheScope` from the result that the server actually sends and apply MCP's caching rules to them.